**Why cost can keep rising after new tool calls stop**

The list-priced total of a Claude Managed Agents (beta) session may still climb after its budget is reached, for as long as open work is unfinished. A call that the developer allows at the cap counts as such work. Fresh tool calls, by contrast, are held back, since the cap is tested ahead of every one. This behavior applies to sessions with async tools.